# Troubleshooting: citations for PDFs with Claude on Amazon Bedrock (Python)

Claude's citations feature shows where the information in an answer about a PDF came from. Two problems can appear when an application adopts it.

## The answer contains only text and no citation data

Check the `document` dictionary in the user message. A PDF is described by `"format": "pdf"`, a `"name"`, and a `"source"` that holds the raw file bytes. Citations need one more key in that same dictionary:

```python
{
    "document": {
        "format": "pdf",
        "name": "earth",
        "source": {"bytes": file_bytes},
        "citations": {"enabled": True}
    }
}
```

Here `file_bytes` is the content of the PDF, read with `open("./earth.pdf", "rb")`. Add the `"citations"` line if it is missing.

## Response handling stopped working after citations were enabled

Turning citations on changes the structure of Claude's response significantly. A reply that used to be just text now comes back as multiple parts of two kinds:

- **Text parts** carry the regular response content.
- **Citations content parts** carry structured data that maps statements back to their locations in the document.

Code written on the assumption that the reply is a single piece of text has to be updated to go through the parts and treat the two kinds differently.

## What the citations content parts contain

For each statement, they describe where Claude found its supporting evidence. That description covers the specific document, the page numbers, and the exact text that influenced the response. An application can display these details beside the answer so that a reader can locate the passage in the PDF.